Reading what a user actually wrote in a Claude Enterprise chat, what the model answered, or what an uploaded file contains takes a Compliance Access Key with `read:compliance_user_data`, used against the chat, message, and file endpoints of Anthropic's Compliance API. Learning only that a chat was created, a file was uploaded, a project changed, someone authenticated, or an admin acted is a different job. That event-level view, which contains no prompts or responses, is the Activity Feed.